With `permissions.denyInsteadOfPrompting` set to `true`, Claude Code (v2.1.319 or later) refuses tool calls that would normally stop at a permission prompt. The refusal is visible in `stream-json` output for those runs that emit a `permission_denied` message. In such runs, the `decision_reason` reads:

```text
no approval surface in this session; permission request denied automatically
```

The value describes a call that was already denied, so there is no pending request to answer.